Owners of a Claude Team organization have two ways to tighten remote use of members' computers in the unified chat and Cowork experience. To keep tasks from the web, from mobile, and from schedules away from a linked computer, they turn off Computer access. To have every new device verified by the user before it connects remotely to Claude on that computer, they use Require trusted devices. Each control is under Organization settings > Capabilities.